Knowing whom a Claude Enterprise spend limit covers is only half of what pins it down. The other half is the repeating time window in which enforcement happens and after which the spend count starts over. In the Spend Limits API these halves are called `scope` and `period`, and together they form a limit's identity. Setting a per-user override with `POST /v1/organizations/spend_limits` is keyed on the same pair, so a second call for the same user and period overwrites the first in place.